Picture a coding assistant on `claude-opus-5-6` whose message thread hit its token trigger and returned a summary. Work resumes in a new thread whose only message is an assistant turn holding that summary, with the system prompt, any `tools`, and the edit sent again. The headers `compact-2026-01-12` and `message-threads-2026-08-12` (both beta) stay as before. The field that opens it is `"thread": {"type": "create"}`:

```json
{
  "model": "claude-opus-5-6",
  "max_tokens": 16000,
  "cache_control": { "type": "ephemeral" },
  "system": "You are a helpful coding assistant...",
  "thread": { "type": "create" },
  "context_management": {
    "edits": [{ "type": "compact_20260112", "pause_after_compaction": true }]
  },
  "messages": [
    {
      "role": "assistant",
      "content": [
        {
          "type": "compaction",
          "content": "Summary of the conversation: the user is building a website..."
        }
      ]
    }
  ]
}
```